Claude Academy is Anthropic's website for learning Claude and AI, and it is generally available at academy.claude.com. It brings three things together in one place on the web: courses, tutorials and completion badges. Anthropic announced the general availability in the Claude changelog under the headline "Claude Academy is now available", filed under the product Claude.